A successful `gh pr create`, `gh pr merge`, or other `gh pr` command that modifies the pull request updates the review status in Claude Code's footer immediately, provided it ran inside the session. Pushing with `git push` there triggers the same update. If Claude Code isn't looking up status at all, for GitHub pull requests or for GitLab merge requests, one possible reason is a variable that switches those checks off: `CLAUDE_CODE_DISABLE_NONESSENTIAL_TRAFFIC`.